`mcp__claude_ai_Apollo_MCP__apollo_organizations_enrich` is the tool used in Step 3, "Enrich Their Company", of the Apollo plugin's enrich-lead skill. Once the person has been enriched, the skill has Claude call this tool with the person's company domain. The purpose is to pull firmographic context, meaning descriptive data about the company rather than the individual.